A recruiting platform schedules three agent runs. One files tickets for broken job postings. One compiles a hiring funnel dataset and posts it to a team channel. The last closes resolved tickets and also writes a report about them. All three touch outside systems, so the developer plans to start them identically.

Claude Managed Agents (beta) sorts them by whether they make an artifact. Work that changes records elsewhere, such as filing, escalating or closing tickets, kicks off with `user.message`, which covers the first run. A session or scheduled run that produces a report, dataset or PR keeps an outcome, a rubric-graded task sent as `user.define_outcome`, even when the artifact is later emailed or posted. That covers the second run.

The third does both, and in that case the artifact decides: it starts with `user.define_outcome` because of the report.